**One value, used in two places**

Both the proxy's `tunnel_domain` setting and the SAN (Subject Alternative Name) of the server certificate draw on a single value in an MCP tunnels deployment on Claude Platform (research preview). It looks like `abcd1234.tunnel.anthropic.com` and is called the tunnel domain. Record it from the tunnel's detail page in the Claude Console together with the `tnl_...` tunnel ID, because the programmatic and manual deploy paths each require the pair.